**MCP data layer protocol**

The data layer protocol is the part of the Model Context Protocol (MCP) that defines the schema and semantics of what passes between MCP clients and MCP servers. An MCP server is a program that provides context, and an MCP client obtains that context for an AI application. The data layer sets out the ways developers can share context from servers to clients. Its underlying RPC protocol is JSON-RPC 2.0.